A 700k-word collection of text would fit in 1M tokens under the older estimate of about 750k words, but not under the newer estimate of roughly 555k words (2.5M Unicode characters). The larger figure describes Claude models that predate the tokenizer change. The smaller figure describes the current tokenizer, which arrived with Claude Opus 4.7, so sizing estimates need to use the figure that matches the model.